A pilot with Claude went well in one department of a manufacturing company, and the chief operating officer now wants it used across the whole organization. She has no written AI strategy and would like outside help with both the plan and the rollout.

The Claude Marketplace, live since September 23, 2026, has a category for this called service partners. Customers can connect there with a consulting partner or a system integrator from the Claude Partner Network. Anthropic names Accenture, Boston Consulting Group and Deloitte as examples. The stated purpose matches her two needs: to build an AI strategy and to roll Claude out across the organization.

Firms that offer consulting or systems integration appear in the marketplace by joining the Claude Partner Network, so the service partners that she finds there come from that network.